A technical writer is asked to tidy the team's approval rules. He capitalizes a few words, adds an `owner` key as a note to colleagues, and drops quotation marks that look unnecessary.

Those edits break the syntax of the Claude Approvals policy file, `.claude/approvals.yml`. Keys and fixed values, such as `observe` and `approves`, are written in lower case. Approvals refuses a file that has an unknown key, so the added note can't stay. Every purpose, `paths` pattern and condition goes in double quotes:

```yaml
version: 1
mode: observe
rules:
  - purpose: "A change takes two people, or one when Claude's review passes."
    paths: ["**"]
    verdict: { claude: comments, seats: 2 }
    override:
      - { if: "claude/code_review = pass", verdict: { claude: approves, seats: 1 } }
```

The reason for a rule belongs in `purpose`, which is one line of text.